**Q: A colleague says PreToolUse hooks in Claude Code have been able to change a tool's inputs since version 2.0.10. Is that right?**

Your colleague is right. The Claude Code 2.0.10 changelog states: "PreToolUse hooks can now modify tool inputs."

That release covered several other areas too. It rewrote the terminal renderer for a smoother interface. It let users enable or disable MCP servers either by @mentioning them or from the `/mcp` command. Bash mode gained tab completion for shell commands. Finally, pressing Ctrl-G opened the prompt for editing in the text editor configured on your system.